A Claude organization can have HIPAA turned on while Claude Code and Cowork run with no HIPAA configuration applied to them. Neither the unified HIPAA configuration for Claude Enterprise plans nor the earlier configuration for Claude Code (local mode) and Cowork (local mode) is in effect for those products in that case. This arrangement is called HIPAA enabled for chat only.